`BetaStorageChangedConcurrentlyErrorDetails` is an error details object in the Claude API's beta External Storage endpoints, which handle buckets registered from an organization's own cloud account. It has two fields. The `error_code` is `"storage_changed_concurrently"`, and `field` is a string naming the storage setting that changed. It accompanies the HTTP 409 error returned when another request changed that setting while this one was running.

```
error_code: "storage_changed_concurrently"
field: string
```